**Durability policy for MCP state handles (SEP-2567)**

A durability policy, such as "baskets expire after 24h idle", states how long the state behind an explicit handle lasts. SEP-2567 (created 2026-03-11) offers it as the answer to a risk it acknowledges: without Model Context Protocol (MCP) sessions, a model might forget to call a cleanup tool like `destroy_basket()`, and state would leak. Servers already rely on TTL-based (time-to-live) expiry rather than the session boundary for cleanup, so the documented policy is the same mechanism made explicit.